A coworking space's desk reservation tool sees three sorts of people come back from signing in with Claude (beta) through its connector: regulars who used Claude before, members who joined by email, and strangers. One lookup order sorts them.

The authorization server searches by `sub` first, the identifier that the OAuth app gives the person. It tries the email address second, and a matching address can need a login first. When both searches come up empty, the tool presents its privacy policy and its own terms before creating an account.

A new member then sees the sign-up steps, if the tool has any, in the same browser session. Choosing a home location is quick, but a long intake form is risky, because Claude's request for access to the account lasts 30 minutes.